A Claude Code mod is a small TypeScript function that hooks into an event Claude Code emits when it does something. Anthropic lists several things a mod can do with one function. It can rewrite a prompt before the prompt reaches the model. It can block, rewrite, or retry a tool call. It can approve or deny a permission request. It can also redact secrets from tool output before Claude reads that output.